**Sanity check before running a script against the wrong workspace**

*I'm about to run a shell script that creates Claude Managed Agents sessions with the `ant` CLI. I logged in weeks ago and honestly can't remember whether I picked our staging workspace or the main one. Is there a quick way to look without logging in again?*

Yes, one command answers it:

```bash
ant auth status
```

Its output tells you both the organization and the workspace that the `ant` CLI is logged in to. Read any warning it shows as well: an environment variable can override your login, and `ant auth status` warns when that is the case. The same check is useful before a `curl` call that borrows your CLI credentials.